Declaring an existing Claude organization free of protected health information (PHI) is the step to avoid for a company that has Legacy Zero Data Retention together with a Business Associate Agreement with Anthropic. That statement shouldn't be made in Anthropic's Verification Portal, and it shouldn't be passed through the account team either. A company holding both arrangements uses a new organization for Enterprise Frontier Safeguards, Anthropic's beta program.